**How many IAM bindings in total for one key shared by all three EFS regions?**

Six. One Cloud KMS key can serve `us`, `eu`, and `global` in Enterprise Frontier Safeguards (EFS, beta) for Claude models on Google Cloud, but the EFS key service has a different address per region, containing `ar-us`, `ar-eu`, or `ar-global`. Each address needs two roles on the key: `roles/cloudkms.cryptoKeyEncrypterDecrypter` and `roles/cloudkms.viewer`.

```bash
for region in ar-us ar-eu ar-global; do
  for role in roles/cloudkms.cryptoKeyEncrypterDecrypter roles/cloudkms.viewer; do
    gcloud kms keys add-iam-policy-binding KEY \
      --project=KEY_PROJECT_ID --keyring=KEY_RING --location=LOCATION \
      --member=serviceAccount:cmek-service@pinnacle-antfort-$region.iam.gserviceaccount.com \
      --role=$role
  done
done
```

Trim the outer list to the regions your key actually serves. Apply these grants before you register the key with Anthropic.